An inquiry or line the estimator has declined stays unquoted until a fresh decision reopens it, and it appears on the list as not quoted by the estimator's decision. One with no ruling yet, shown by `draft` or by a set `bid_decision_reset`, gets priced only on an instruction given in the run, and the quote notes that it went ahead on an unconfirmed recommendation. Claude learns which case applies from the intake fields `bid_decision_state` and `line_bid_decision`, not from conversation context, under the rules of quote-build in Anthropic's Claude for Manufacturing plugin.